The `sandbox` block of `settings-hipaa.json`, the HIPAA settings example in anthropics/claude-code, makes the Bash commands Claude runs start in the sandbox. Claude Code (local mode) exits at startup if the sandbox can't start. Only managed settings can list the hosts that sandboxed commands reach, and credential files and variables are hidden from those commands. Two kinds of command run outside the sandbox: those matching a developer's own `excludedCommands` entries, and those a developer types at the `!` prompt.